At night a Python script grades coffee tasting notes for a small roastery by sending them to Claude. When a run goes wrong, its author can't tell which URLs were hit or what status codes came back.

A logging middleware in the Anthropic Python SDK prints both. Middleware is a function that runs before a request is sent and after its response is received:

```python
from typing import Any

from anthropic import Anthropic, APIRequest, APIResponse, CallNext


def logging_middleware(request: APIRequest, call_next: CallNext) -> APIResponse[Any]:
    print(f"-> {request.method} {request.url}")
    response = call_next(request)
    print(f"<- {response.status_code}")
    return response


client = Anthropic(middleware=[logging_middleware])
```

The first `print` shows the method and URL on the way out. `call_next(request)` forwards the request, and the second `print` shows the status code. Automatic retries run the function again, so each attempt is logged. This form suits `Anthropic`; `AsyncAnthropic` accepts only async middleware.